**Working with federation rules from Rust (beta)**

Defining a new federation rule for an organization is a `POST` to `/v1/organizations/federation_rules`, made in the Anthropic Rust SDK by `create(RuleCreateParams)`. Paging through rules is a `GET` on the same path, made by `list(RuleListParams)` and typed `Page<BetaFederationRule>`. One rule is addressed at `/v1/organizations/federation_rules/{federation_rule_id}`, where `retrieve(RuleRetrieveParams)` reads it with `GET` and `update(RuleUpdateParams)` changes it with `POST`. Deletion has no method, while `archive(RuleArchiveParams)` posts to that path plus `/archive`. Everything except listing resolves to `BetaFederationRule`. Look for these on the beta accessor `client.beta().organization().federation().rules()`.

```text
client.beta().organization().federation().rules().archive(RuleArchiveParams)
    -> BetaFederationRule
```